**Why a cloud task can still need the desktop app**

A task running in the cloud may still depend on your computer: Claude Desktop has to remain open and connected for as long as Claude is browsing with the browser included in that app. That included tool is the built-in browser. Subscribers on Pro, Max, Ultra, Team, or Enterprise plans get it with Claude Desktop on macOS, Windows, or Linux (beta), except where an organization's owner has switched it off.